Before letting her team use a new store-auditing tool, an agency owner called Nkechi always asks whether its advice might steer clients toward a particular vendor's products. Her agency looks after several BigCommerce shops, and she passes recommendations on under her own name.

For BigCommerce Sales & CRO - Automations.app, a plugin that audits a BigCommerce store URL to find what is costing sales, the Claude marketplace listing answers her directly: "Results may recommend Poptin’s own BigCommerce app or free signup, or mention paid plans."

The word "may" means that such suggestions are possible, though not promised in every result. Nkechi tells her staff to expect three things: a recommendation of Poptin's BigCommerce app, a recommendation of its free signup, or a mention of paid plans. When one appears, they tell the client that the listing disclosed this possibility.